The WorkOS connector for Claude, which lets users manage a WorkOS workspace in plain language, comes with controls for admins. An admin can disable the connector entirely or restrict it to read-only. Apart from those settings, the connector's access is always scoped to what the user's role is allowed to do, so Claude cannot go beyond that role's permissions.